The internal-investigation skill belongs to the employment-legal plugin, also called the Employment Counsel plugin, in Anthropic's claude-for-legal GitHub repository. It is a shared reference framework for managing an internal investigation from intake through the final memo. The framework covers six things: a privileged investigation log, document processing with needle-finding (surfacing what matters from a dump of documents), source coverage tracking, Q&A against the log, memo drafting and audience summaries.